**Assigning an owner for expiring sealed data in S3**

*I'm dividing up setup tasks for EFS on Claude Platform. The Amazon S3 bucket, encryption key, and roles are assigned. Which teammate should build the thing that purges expired safety data?*

Nobody needs that task. When you use an Amazon S3 bucket for Enterprise Frontier Safeguards (EFS, in beta) on Claude Platform, you don't set up any cleanup for Sealed Safety Data, the prompts, responses, and model reasoning encrypted in Anthropic's format. Anthropic deletes an object from your bucket once everything in it is past the retention period, which is up to 28 days after the request is sent.

One exception is worth telling the team: old versions and some objects stay longer, so the bucket can still contain items older than the retention period.